**Q: I assumed Rakuten regretted building its own agent infrastructure, given that it later adopted Claude Managed Agents. Was that early work seen as a mistake?**

Not according to Yusuke Kaji, General Manager of AI for Business at Rakuten. In a Q&A with Anthropic, he said the company had a strong early hunch that agents would need persistent compute, memory and storage to get beyond chat-based AI interaction, and that this "turned out to be exactly the right bet." Rakuten's engineers put significant effort into building from scratch the infrastructure that would make their agents reliable and scalable. Kaji's verdict on that work was: "That was the right call at the time, because no one else had done it before."